**Unprompted Microsoft 365 reads through your own server**

Tools such as `read_resource`, `chat_message_search`, `sharepoint_search`, and `outlook_email_search` can run with no prompt in the Claude tab even when an organization hosts the remote MCP server. As many as 23 read-only tools without a `toolPolicy` entry behave this way, and a single account shared by all users exposes to Claude whatever that account can read. The address doesn't matter. From version 20.12914.0, Claude Desktop on 3P identifies a self-hosted Microsoft 365 server by an `http` value for `transport` and a `name`, in any letter case, of `m365`, `microsoft_365`, `microsoft-365`, or `Microsoft 365`.

```json
"transport": "http",
"name": "Microsoft 365"
```